Suppose a long tool-using Claude session is getting large and your code decides it's time for a summary. The SDK tool runner can send that on-demand compaction request on your behalf. It waits until the turn underway has finished, tool calls included, then requests the summary and adopts the returned message as its whole history. Supplying the beta `compact-2026-09-04` at runner creation is your job. The trigger in Python is shown below; Ruby uses `compact_before_next_turn`, C# and Go use `CompactBeforeNextTurn()`, and TypeScript, Java and PHP use `compactBeforeNextTurn()`.

```python
runner.compact_before_next_turn()
```